Filling in an agent config for a school-district scheduling product, a developer stops at the model choice. The first agent formats weekly bus rosters. A second, planned for later, will rebuild the district's whole timetable system over a very long run, and it is the toughest job on the roadmap.

For Claude Managed Agents, the recommended default model is `claude-opus-5-6`, so the roster agent gets that one. The other option is `claude-fable-5-2` (Claude Fable 5.2), the choice for the hardest long-horizon work, which describes the timetable rebuild.

The model is part of the agent config, together with tools, skills and the system prompt. Each agent therefore has its own model, while an environment (the sandbox configuration) is reusable across agents and can serve both.